**Fixed requirements versus adjustable conventions in the pitch-deck skill**

Anthropic's financial-services repository contains a Pitch Agent skill, pitch-deck, for filling investment banking slide templates. Some of its rules bind Claude in every template, and others are starting points.

**Fixed.** Six MUST requirements are non-negotiable regardless of template:

- All text has sufficient contrast with its background.
- Tabular data goes in actual table objects, not tab-separated text.
- Pasted charts and tables fill their designated area.
- Formatting is consistent.
- All content stays within the slide edges.
- No placeholder formatting remains: colored instruction boxes are removed, and the main body uses dark text on a light background per the template.

**Adjustable: font sizes.** These typical ranges yield to the template's specifications.

| Level | Size | Style |
|---|---|---|
| Title | 40-48pt | Bold |
| Subtitle | 18-22pt | Bold |
| Section header | 14-16pt | Regular |
| Block label | 12-14pt | Regular |
| Block content | 11-14pt | Regular |
| Table header | 10-12pt | Bold |
| Table body | 9-11pt | Regular |
| Footnotes | 8-9pt | Italic |

**Adjustable: rounding.** Here the conventions shift with the magnitude of the values and the template style. Markets of $10bn or more go to the nearest $1bn (18.5 becomes $19bn), and smaller ones to the nearest $0.5bn or $0.1bn (2.3 becomes $2.5bn). Ranges follow the precision of their sources (14.9-22.1 becomes $15-22bn). A CAGR, or compound annual growth rate, of 16.4% appears as 16% or 16.5%. Market share goes to the nearest 5% (21.4% becomes 20%) or matches the source data, and multiples keep one decimal (9.69 becomes 9.7x). Rounding should not materially change a figure, so smaller values take finer precision.